A maintainer who opens a vulnerability report should learn two things from its opening paragraph alone: what is broken and why it matters. No code should have to be executed to reach that understanding. Anthropic's way to meet this goal is to describe both the bug and its impact in plain language, a rule it lists first among its reporting recommendations in the article "Preparing your security program for AI-accelerated offense."